**To share an environment between two Claude Managed Agents agents, I figured I'd write a YAML file describing the existing one so `ant apply` picks it up. Good plan?**

That plan creates a second environment. When reusing an environment (the sandbox config) that already exists, write no environment file and leave it off the command line:

```sh
ant apply --dry-run -v agents/<name>.md
ant apply agents/<name>.md
```

Refer to the existing environment by its `env_...` ID wherever one is named. In runtime code, that ID is the `environment_id` passed to `sessions.create()`. For a scheduled agent, it goes in the `environment_id` field of the deployment file, `deployments/<name>.md`.